*Did Section already think of AI as a strategy tool before trying it on board prep?*

Not really, by COO Taylor Malmsheimer's account in Anthropic's case study. Before August 2023, most of the AI use cases Section shared internally came from the operations team and were of the kind she summed up as "automated this process that took me forever." Then she and CEO Greg Shove had AI platforms role-play a board member ahead of a board meeting, and Claude's performance changed their view. Malmsheimer described the realization for leaders who develop intellectual property: "My God, this can be a partner in developing that IP, in this thinking and preparation." From then on Section saw AI as a strategic thought partner.